Output tokens fell by 20 to 25% with no loss in results when one company compared a newer Claude model at medium effort against its predecessor at high effort. The company was Factory, which builds enterprise AI coding agents, and the comparison ran on its internal evals. The predecessor was Claude Opus 5. The newer model, Claude Opus 5.5, became the first from Anthropic for which Factory would set medium effort as the default.